**Q: My Claude support prompt is one giant block, and debugging it is painful. How should I organize it in Python?**

Split it into subsections and write one part at a time, task by task. Debugging gets easier because you can adjust individual parts more quickly.

Anthropic's car insurance example keeps each part as a string constant in `config.py`. The greeting and general guidance part wraps company background, products, hours and a phone number in `<static_context>` tags. Shortened here, with the background paragraph omitted:

```python
STATIC_GREETINGS_AND_GENERAL = """
<static_context>
Acme Auto Insurance: Your Trusted Companion on the Road

Acme Insurance offers the following products:
- Car insurance
- Electric car insurance
- Two-wheeler insurance

Business hours: Monday-Friday, 9 AM - 5 PM EST
Customer service number: 1-800-123-4567
</static_context>
"""
```

Car insurance and electric car insurance information then get constants of their own.